**What can I filter on in Claude's MCP client spans?**

These OpenTelemetry spans, which the Claude API emits for messages it sends to an MCP server, carry:

- `mcp.method.name`: the method, such as `tools/list`.
- `mcp.protocol.version`: the MCP version sent with the message.
- `anthropic.mcp.server.name`: the server's `name` in the request's or agent's `mcp_servers`.
- `gen_ai.tool.name`: the tool's name, only on `tools/call` spans.
- `jsonrpc.request.id`: the JSON-RPC `id`, absent on notifications.
- `server.address`: the host in the server's `url`.
- `server.port`: the `url`'s port, or its scheme's default port.
- `network.protocol.name`: `http`.
- `network.transport`: `tcp`.
- `rpc.status_code`: the JSON-RPC error's `code`, such as `-32602`, if the server returned one.

Failed messages also have `error.type`.